**I wrote a handler that takes `MessageBatchIndividualResponse`. Will it do for beta batch results too?** *Fairly new to the Claude Java SDK. The handler prints one result per request, and I'm adding a second job that needs a beta feature.*

The beta job uses a different class. `MessageBatchIndividualResponse` represents one request's result on the ordinary Message Batches path, `client.messages().batches()`. A batch that needs a beta feature goes through `client.beta().messages().batches()`, where result classes carry a `Beta` prefix. The per-request result there is `BetaMessageBatchIndividualResponse`, so give the beta job a handler typed for it:

```java
void handle(MessageBatchIndividualResponse response) { }      // ordinary path
void handle(BetaMessageBatchIndividualResponse response) { }  // beta path
```

Batch results arrive in any order, so match each one to its request by custom ID and never by position.